Late in a long session, a screenwriting assistant needs the model to work harder on one tangled plot revision, and its developer doesn't want to lose the cached script discussion. Changing top-level `effort` on the Claude API always invalidates the messages cache.

The cache-preserving form is a system message placed inside `messages[]`, after the cached prefix, with the new level filled in:

```json
{"role": "system", "content": [], "output_config": {"effort": ...}}
```

It sits behind the beta `mid-conversation-output-config-2026-07-01` and is available on these models:

- Claude Fable 5.2 and Claude Fable 5.1
- Claude Mythos 5.2 and Claude Mythos 5.1
- Claude Opus 5.6, Claude Opus 5.5 and Claude Opus 5
- Claude Sonnet 5.6 and Claude Sonnet 5.5
- Claude Haiku 5.5 (thinking on only)

On any other model, pin `effort` per route instead of varying it per request.